One lot number recorded against two different parts, or a production work order listed twice with quantities that disagree, share a symptom: a key occurs more than once on a side where only one occurrence is expected. That repeated appearance where uniqueness should hold is the detection test. In the data-consolidate skill of the Claude for Manufacturing plugin, such cases are classified as Class 8, named "Duplicate key".